A tech lead at a fintech startup is sketching an isolated environment for Claude Code and keeps guessing how the firewall, the saved login and the shell should fit together. She would rather read a complete setup that already works.

The `anthropics/claude-code` repository on GitHub has one in its `.devcontainer` directory. This reference dev container (a dev container is an identical, isolated Docker environment that every engineer on a team can run) combines four pieces: the Claude Code CLI, an egress firewall for outbound traffic, persistent volumes, and a Zsh-based shell.

It is provided as a working example and not as a maintained base image, so she should not treat it as an image that is kept up for her team to build on. Its purpose is to show how the pieces fit together before she applies them to her own configuration.